The whole-application path for Enterprise Frontier Safeguards (EFS) on Claude Platform is the setup in which one user profile covers an entire application. It applies when you answer No to the question about your end users and hold the key and bucket. On this path two EFS steps are skipped: the eligibility check and the eligibility mark. The user profile itself still needs Anthropic's approval.